To report a problem or share feedback from Claude Code, type `/feedback` at the prompt and compose the report in your own words. Having Claude draft the report is no longer an option, since Claude-drafted feedback was removed on December 7, 2026. That removal also took away the draft cards, the `/feedback` queue, and the tool named SendFeedback.